`yarn link` and `pnpm link --global` are the two ways that CONTRIBUTING.md gives for linking a local clone of anthropic-sdk-typescript, the Anthropic SDK for TypeScript repository, into another package. Each is run first inside the clone, then again in the other package with the name `@anthropic-ai/sdk` added:

```sh
# With yarn
$ yarn link
$ cd ../my-package
$ yarn link @anthropic-ai/sdk

# With pnpm
$ pnpm link --global
$ cd ../my-package
$ pnpm link --global @anthropic-ai/sdk
```